**Q: Can a quick lookup tool report `status: "failed"` on its very first result, or is `status` reserved for async calls?**

It can. On the Claude Messages API, the first result of any tool that your application runs may carry `status: "completed"` or `status: "failed"`. Neither value makes the call async, so such a call doesn't need the wait tool. `failed` means the same as `is_error: true`, needs non-empty text `content`, and can't appear alongside `is_error`.

```json
{ "type": "tool_result", "tool_use_id": "toolu_03", "status": "failed", "content": "No order has that number." }
```

Batch processing is the exception: a `tool_result` block there can't have a `status` field with any value.